**What does Anthropic's `resized_size` function hand back, and can I call it with just width and height?**

It returns the `(width, height)` that Claude resizes an image to, measured before padding. An image already within the limits comes back with its dimensions unchanged. The two-argument call is right only for models on the standard resolution tier, because the defaults are `max_edge=1568` and `max_tokens=1568`. Check your model's tier first, and pass `max_edge=2576, max_tokens=4784` for the high-resolution tier.

```python
import math


def count_image_tokens(width: int, height: int) -> int:
    return math.ceil(width / 28) * math.ceil(height / 28)


def resized_size(
    width: int,
    height: int,
    max_edge: int = 1568,
    max_tokens: int = 1568,
) -> tuple[int, int]:
    def fits(w: int, h: int) -> bool:
        return (
            math.ceil(w / 28) * 28 <= max_edge
            and math.ceil(h / 28) * 28 <= max_edge
            and count_image_tokens(w, h) <= max_tokens
        )

    if fits(width, height):
        return (width, height)
    if height > width:
        resized_h, resized_w = resized_size(height, width, max_edge, max_tokens)
        return (resized_w, resized_h)

    aspect_ratio = width / height
    lo, hi = 1, width
    while lo + 1 < hi:
        mid = (lo + hi) // 2
        if fits(mid, max(round(mid / aspect_ratio), 1)):
            lo = mid
        else:
            hi = mid
    return (lo, max(round(lo / aspect_ratio), 1))


print(resized_size(1075, 1520))  # (924, 1307)
print(resized_size(1075, 1520, max_edge=2576, max_tokens=4784))  # (1075, 1520)
```